**Workflow prompt keyword and `/bug` in Claude Code 2.1.178**

The workflow prompt keyword in Claude Code changed in version 2.1.178. It triggers only on explicit phrases like "run a workflow" or "workflow:", not on any mention of the word, and it uses a purple shimmer highlight. The `/bug` command changed in that release as well. It requires a description before submitting, and it no longer uses model-refusal text as the title of the GitHub issue.